For checking a Questrade brokerage account through Claude, the tool names cover accounts (`list_accounts`), the portfolio and positions (`get_portfolio`, `get_positions`), balances (`get_balances`), balance sheets (`get_balance_sheet`, `get_balance_sheet_account`), account activities (`get_account_activities`) and order history (`get_order_history`). All eight appear in the tool list of the Questrade MCP server on the Claude marketplace.